SPIRE Server and SPIRE Agent come first in a new SPIRE deployment meant to federate with Anthropic, and the SPIRE OIDC Discovery Provider follows as its own service alongside SPIRE Server. The provider, which publishes the trust domain's discovery document and signing keys, is left out of a default SPIRE install. Workload Identity Federation to the Claude API in `discovery` mode depends on it being both deployed and publicly reachable.